A microscopy specialist has two jobs going on his computer: an hour-long image segmentation and a quick statistics run. The quick one fails, and the Claude desktop app displays **This analysis ran out of memory**.

When the desktop app shows that message for Claude Science (beta, paid Claude plans), it offers a button that raises the memory limit. The label names the new limit, for example **Raise limit to 12 GB**. He selects the button and follows the steps.

Timing matters in his case, because applying the new limit stops any running jobs. The segmentation would be stopped too, so he may want to let it finish before he applies the change.